**Claude Tag and HIPAA eligibility**

Claude Tag, which is Claude working in Slack on Team and Enterprise plans, is not a HIPAA-eligible service under Anthropic's Business Associate Agreement (BAA). Do not submit protected health information (PHI) to it. If anyone in the Slack workspace handles PHI, configure Claude Tag so that it cannot read, search or connect to places that might include PHI. On a Team plan, don't deploy Claude Tag in a workspace where PHI may be present.